`cache_missed_input_tokens` is an integer that Claude API cache diagnostics attaches to the four `*_changed` miss reasons: `model_changed`, `system_changed`, `tools_changed` and `messages_changed`. It estimates how many input tokens fell after the divergence point. Because it is derived from byte lengths before tokenization, it is a magnitude indicator rather than a billing number, and it can differ from, and occasionally exceed, `usage.input_tokens`.

```json
{
  "cache_miss_reason": {
    "type": "system_changed",
    "cache_missed_input_tokens": 41850
  }
}
```